**Step 6 of the launch-review skill: two required outputs**

Step 6 of the launch-review skill in Anthropic's product-legal plugin (claude-for-legal repository) requires two outputs, and neither is optional. Output 1, printed first, is the privileged launch review memo. Output 2 is a redacted ticket-comment block, set off by a divider and header:

```markdown
---

## SAFE TO POST TO TRACKER (non-privileged)
```

Only Output 2 is pasted to the tracker. Output 1 is internal legal work product, kept in the matter file (Drive, DMS or wherever the plugin's CLAUDE.md config says review docs go) and distributed only to people inside the privilege circle.